Self-hosted runners for Claude Code began reporting three host conditions to Anthropic's service in version 2.1.337. A runner tells the service when its host asks for another model provider, when the host defaults to plan mode or accept edits mode, and when the host bans auto mode in managed settings.